`partials/rules/account-only-systems.md` is a rule file in Anthropic's Claude for Financial Advisors plugin that the `/pre-meeting` skill points to before reading the custodian, the firm that holds a client's accounts. The skill tells Claude to find the household's accounts first, the way that file says, because a custodian knows accounts and their owners but not households. The custodian read then goes out with the accounts that the advisor confirmed.